At a company that sells invoicing software, hard billing disputes wait two days because agents spend their mornings explaining, yet again, how to change a logo on an invoice. When a trickier question comes up, they dig through the help center, the pricing notes and the setup manual.

A support chatbot built with Claude on Claude Platform addresses both problems. Claude handles a large number of similar questions efficiently, which frees human agents for more complex issues such as those disputes. It can also quickly retrieve, process and combine information from vast knowledge bases, whereas human agents might need time to research or consult multiple sources.

The developer assigns the repeated how-to questions and the multi-document lookups to Claude, makes sure the needed product information reaches Claude's context, and leaves disputes with staff.